Claude Opus 4.5 and Claude Haiku 4.5 support extended thinking on Claude Platform, the `"enabled"` thinking type with a fixed `budget_tokens` budget, and neither supports adaptive thinking. They differ on effort. Claude Opus 4.5 supports effort together with the thinking budget. Claude Haiku 4.5 has no effort support, so it offers extended thinking alone among the three capabilities.